Copying the getting-started examples for Claude Managed Agents (beta) unchanged assumes one thing: that you are calling the Claude API. Two groups of developers take a different path. They first complete their platform's own setup steps instead of the Claude API ones, then read how requests are made there and adjust the examples. The platforms concerned are Claude Models on Google Cloud (Anthropic managed) and Claude Platform on AWS.